`--hold-idle-file <path>` names a file that your host keeps changing in order to hold an idle session on the Claude Code self-hosted runner. The hold has a ceiling: `--max-hold-min` releases a held session anyway after its set number of idle minutes. The flag is unset by default, pairs with `SELF_HOSTED_RUNNER_HOLD_IDLE_FILE`, and requires Claude Code v2.1.311 or later. The runner executes Claude Code cloud sessions on your hosts; self-hosted environments are in public beta on Team and Enterprise plans.

```bash
claude self-hosted-runner --environment-secret-file /etc/runner/secret \
  --release-idle-session-min 30 --hold-idle-file /var/run/runner/hold
```